Two services share a workspace API key on Claude Platform and are being switched to Workload Identity Federation, which issues short-lived tokens in exchange for an identity provider's JWT. The first manages Skills and Files and must keep the access the key gave it, so its rule in that same workspace gets `workspace:developer`. The second only calls Claude and manages no resources of any kind, which is the case that `workspace:inference` is intended for.